Marcus wanted approval prompts in Claude Code to be answered automatically, so he configured an agent to weigh in whenever permission was requested. After an update, he got an error message in place of the agent's run.

His setup was an agent-type hook on `PermissionRequest`, the hook event for permission requests. Claude Code 2.1.280 (September 22, 2026) changed `PermissionRequest` hooks so that an agent-type hook no longer runs there. The reason was that its answer could never allow or deny the request, so Marcus's agent had not been deciding anything even before the update. Since that release, Claude Code shows an error pointing to command or http hooks.

The fix is to replace the agent-type hook on `PermissionRequest` with a command hook or an http hook.